Claude API credits are sold through the Claude Console. The place to purchase them is the Console's Billing page, whose address is `platform.claude.com/spending/billing`, and the minimum purchase is $5 USD. A developer who wants to start small can buy exactly that amount, while anything under $5 falls below the minimum. Standard accounts pay with a major credit card.